**Does Cursor's team just run Claude Fable 5 on everything?**

No. To balance cost and performance, Nate Schmidt's team at Cursor paired Claude Fable 5 with faster, lighter models for routine work and brought it in for problems where capability was the constraint. Schmidt said in Anthropic's July 2026 customer story that this combination was the most effective setup they had run. For really gnarly problems, which he calls "the p99 of problems," what he tries to optimize is time to solution. His view on those cases: "I think Fable is the best model for solving our hardest problems."